Firmware for a smart thermostat lives in one GitHub repository and the companion phone app in another. A developer wants a single agent to keep the message formats in both aligned, and asks where access to the two codebases gets configured.

In Claude Managed Agents, a repository is placed on the sandbox's disk through a `github_repository` mount, defined by its URL with optional `mount_path` and `checkout`. Each mount takes an `authorization_token` as its credential. Two mounted repositories mean two such fields to fill, one on the firmware mount and one on the app mount, collected at session setup.

These tokens cover the mounts, which are filesystem-only. If the agent should also open pull requests, it needs the GitHub MCP server, whose credential is a separate item created with `vaults.credentials.create()`.